Deny rules in Claude Code accept glob patterns in the tool-name position as of version 2.1.166. A glob is a wildcard pattern, and the pattern below denies all tools:

```
"*"
```

Allow rules are stricter, since they reject non-MCP globs. The release also made Claude Code warn at startup when a deny rule names an unknown tool.